# Tutorial: shaping what a TypeScript Agent SDK agent returns

Three `query()` options affect the form of an agent's output: one for plans, one for results, and one for what streams along the way.

**Step 1: customize the planning workflow.** In plan mode, selected with `permissionMode: 'plan'`, the string in `planModeInstructions` takes the place of the default workflow body. The CLI wraps it with its own plan-mode preamble and with a footer that tells Claude how to hand over the plan.

```typescript
import { query } from "@anthropic-ai/claude-agent-sdk";

for await (const message of query({
  prompt: "Plan the move from callbacks to async/await",
  options: {
    permissionMode: "plan",
    planModeInstructions: "List affected files first, then ordered steps.",
    includePartialMessages: true,
  },
})) {
  console.log(message);
}
```

**Step 2: watch partial output.** The call above sets `includePartialMessages` to `true`, which puts partial message events in the stream. They are absent by default, since the option starts as `false`.

**Step 3: define a result format.** For a call whose result another program will read, pass a JSON Schema through `outputFormat`. The shape is `{ type: 'json_schema', schema: JSONSchema }`.

```typescript
const options = {
  outputFormat: {
    type: "json_schema",
    schema: {
      type: "object",
      properties: { filesChanged: { type: "number" } },
      required: ["filesChanged"],
    },
  },
};
```

**Step 4: avoid the deprecated thinking limit.** Existing code may cap the thinking process with `maxThinkingTokens`. That option is deprecated, and `thinking` is the one to use in its place.